Priya maintains an internal audit dashboard and has been asking administrators to email her whenever they change an organization setting in Claude, noting the old and new values. The emails arrive late or not at all.

The Compliance API already records these changes. Calling `GET /v1/compliance/activities` returns a paginated activity list, and a settings change appears there as a `ClaudeOrganizationSettingsUpdated` activity. That activity holds an `updates` array with one object for each setting that changed. An object's `type` field identifies the setting and defaults to that setting's identifier, for example `"claude_code_fast_mode_enabled"`. Beside it are `current_value` and `previous_value`, both optional and nullable, so Priya's parser has to cope with a missing field or a null. She should also keep paging until `has_more` is `false`, because a page can hold fewer than `limit` activities.